**Self-hosted runner git reads: symlinks and ask-first cases**

Git reads without workspace trust on the Claude Code self-hosted runner became stricter in version 2.1.348, a breaking change dated December 15, 2026. They failed when a `.git/index` or `.git/objects` entry was symlinked. They also started asking first in three situations: for `git ls-remote`, when the command followed a prefix like `timeout`, and on Windows.